# Decision guide: permission mode, `canUseTool`, or a `PreToolUse` hook?

The TypeScript Agent SDK offers several controls over tool execution, and each one answers a different need.

**You want to set the overall posture of a session.** Choose a `PermissionMode` value:

- `"default"` gives standard permission behavior.
- `"acceptEdits"` accepts file edits automatically.
- `"plan"` is planning mode, in which Claude explores and plans.
- `"dontAsk"` denies any call that would otherwise have produced a prompt.
- `"auto"` has a model classifier review actions such as shell commands and network requests.
- `"bypassPermissions"` skips most permission checks, although some controls continue to apply.

**You want your own code or interface to answer permission prompts.** Write a function of type `CanUseTool`. It takes the place of the interactive prompt, and the SDK invokes it at the point where permission evaluation ends in a prompt.

**You want to inspect calls that are already approved.** `canUseTool` is the wrong tool for this. Two kinds of call run without ever reaching it: those approved by an `allowedTools` entry or an allow rule in settings, and those approved by the permission mode itself, for example a file edit under `"acceptEdits"`. A `PreToolUse` hook runs for these calls as well, so put the check there.

**You want to pre-approve a tool completely.** An allow rule has a limit. Certain actions are auto-approved by no permission mode, and an allow rule does not pre-approve them either. Adding a tool to `allowedTools` therefore does not guarantee that every action it takes proceeds without further evaluation.